# Troubleshooting: Claude Code telemetry is missing at a collector that requires a token

**Symptom.** Your organization set an OpenTelemetry collector in the Enterprise Admin Console, the collector requires a token, and data from some Claude Code terminal sessions never shows up.

**First check.** Ask the developer to run `/status` in Claude Code and read the **Telemetry** row, which tells whether that session sends to your collector. Some sessions send nothing to it: a `claude ssh` session on any computer and, on a computer with no managed settings, a session that uses a claude.ai login, an Anthropic API key, or the developer's own base URL.

**If the row shows `configured to send to`.** That text doesn't prove delivery, so confirm at the collector that records arrive. With **Collector authentication** set to **Reuse the inference credential**, three causes explain refused data:

1. *The session doesn't use your connection*, meaning the provider or gateway on the console's **Connection** page. It has no token to reuse, so the collector refuses its data while the row looks unchanged.
2. *The developer uses in-app Google sign-in.* Claude Code doesn't reuse the Google token, and the collector gets no token.
3. *The reused token expired.* Claude Code reuses the bearer token, if there is one, from your **Helper script**, gateway sign-in, or identity provider. After expiry it sends without a valid token until the next model request, and refused data is lost.

**Fix for the first two causes.** Set an **OTLP headers helper script** and install it on each computer. Every session's data then carries its headers, and an `Authorization` header from the script takes the place of the reused token. The script runs only on computers that accept your organization's commands.

**Warning.** A reused token can make model requests as the developer, so reuse it only with a collector that you operate.